A sign shop's ordering agent sent a banner to a preflight service that silently died. The developer had capped pauses at five minutes and assumed that the job would be dropped after that, yet an hour later the agent is still pausing.

The agent uses async tools on the Claude Messages API, where a call answered with `status: "running"` keeps accepting results and the `wait` tool lets Claude pause. The time limit, the smaller of `timeout_seconds` and `max_wait_seconds`, covers a single wait. It does nothing to the running call, and `claude-opus-5-6` can call `wait` again after each one.

To give up on a call that never finishes, the application ends the call early. The API measures no timeout, so that decision belongs in the shop's code. Raising the cap to pause longer has a cost as well: a wait that outlasts the prompt cache's lifetime loses the cache.